**Q: Our team uses Claude on Google Cloud, the Anthropic managed option, and I'm a bit lost on the URL. What does downloading a skill version's content look like?**

On Google Cloud (Anthropic managed), the beta Download Skill Version Content path sits after a prefix that names your project and workspace:

```bash
curl https://claude.googleapis.com/v1/projects/$ANTHROPIC_GOOGLE_CLOUD_PROJECT/locations/global/workspaces/$ANTHROPIC_GOOGLE_CLOUD_WORKSPACE_ID/invoke/v1/skills/$SKILL_ID/versions/$VERSION/content \
    -H 'anthropic-version: 2026-10-21' \
    -H "Authorization: Bearer $(gcloud auth application-default print-access-token)"
```

The host is `claude.googleapis.com`, the location segment is `global`, and the skill path `/v1/skills/.../content` follows `/invoke`. For authentication, the Bearer value is an access token printed by `gcloud auth application-default print-access-token`. Fill in `SKILL_ID` and the version ID in `VERSION`, and the response is that version's zip archive.